**How the Claude Cookbook RAG judge treats wording**

The judge model in the Claude Cookbook's Retrieval Augmented Generation (RAG) guide, dated July 2, 2024, graded generated answers on substance instead of phrasing. In the recorded end-to-end evaluation, Claude 3.5 Sonnet compared each Generated Answer with a reference called the Correct Answer. It passed answers that used other words, put points in another order, or supplied extra detail. Two conditions applied: the answer could not contradict anything in the Correct Answer, and it could not leave out critical information. An answer on prompt examples that elaborated beyond the reference, for instance, was marked correct.